Priya builds the authorization server for a project-tracking product with a Claude connector. Customer administrators currently paste an issuer URL into her settings page by hand, and she wants one approval screen to replace that step.

Express admin setup, an optional part of Enterprise Managed Auth (Claude Team and Enterprise plans), fits: the administrator clicks **Connect** in Claude and approves one consent screen. Enterprise Managed Auth connects an organization's users to a connector without per-user OAuth consent. Claude opens the setup with this OAuth authorization request:

```http
GET /authorize?response_type=code
  &client_id=your-registered-client-id
  &redirect_uri=https://claude.ai/api/mcp/auth_callback
  &scope=ema_issuer:manage
  &resource=https://mcp.example.com
  &state=opaque-value
  &code_challenge=pkce-challenge&code_challenge_method=S256
```

The `resource` value names her MCP server, `state` is opaque, and the PKCE challenge uses `S256`. Priya's server must match the client ID and redirect URI in full, let only workspace administrators approve, and never grant `ema_issuer:manage` unasked.